A fourth-grade teacher hears a colleague mention an AI tool that knows their state's learning standards. He wonders when it appeared, who it was meant for, and what it actually includes.

The tool is Claude for Teachers, which Anthropic introduced in July 2026. At that introduction it gave verified U.S. K-12 educators free access to premium Claude capabilities. Two of those capabilities bear directly on his question. The first is a set of teaching skills grounded in learning science. The second is a direct connection to academic standards in all 50 states, with high-quality curricula mapped to those standards. His state is therefore covered wherever he teaches in the U.S. The free access came with a condition: it was for educators who had been verified as U.S. K-12 educators.